# Architecture decision record: explicit cache breakpoint for a warehouse assistant

**Status:** Accepted

**Background.** The assistant calls the Claude Messages API with five fixed blocks of handling instructions. A sixth block follows with the current time and the operator's message. We want prompt caching, which reuses a prompt prefix that ends at a breakpoint, a block where `cache_control` applies.

**Options considered**

1. *Automatic caching*, enabled by one top-level `cache_control` field. It puts the breakpoint on the last cacheable block, which for us is block 6.
2. *Explicit breakpoint on block 6.* The position is the same as in option 1, only chosen by hand.
3. *Explicit breakpoint on block 5*, the final block that never varies.

**Analysis.** A cache entry is a hash over the entire prefix, up to and including the marked block. Altering that block or an earlier one changes the result. Under options 1 and 2 the timestamp falls inside the hash, so no two requests agree at block 6. The system then looks back through blocks 5 to 1 for earlier entries. It finds none, because those blocks never held a breakpoint and writes occur only at breakpoints. Each call would be billed a fresh cache write and would never receive a cache read.

**Decision.** We take option 3. With `cache_control` on block 5, every subsequent request reads the cached prefix.

**Rule for future prompts.** Mark the last block whose prefix is identical across all requests meant to share a cache. Timestamps, per-request context and the incoming message make up the varying suffix, and the marker goes where the static prefix ends.